**One object for listing and calling MCP tools**

Finding out which tools a Model Context Protocol (MCP) server offers and running one of them are separate tasks, yet a TypeScript program performs both through a single object. There is no second object for tool calls: each operation is a method on the same instance. In TypeScript MCP SDK 2.0.0 or higher, that instance belongs to the `Client` class, which is imported like this:

```typescript
import { Client } from "@modelcontextprotocol/client";
```